An Admin API key that has expired, been deleted, or been disabled can no longer read or replace the Claude Desktop configuration, and neither can a key that the server doesn't recognize. Send any such key in the `x-api-key` header to `https://api.anthropic.com/v1/organizations/desktop_config` and the response is `401`. Other key problems have different codes on this endpoint: a key without the needed scope gets `403`, and a malformed key gets `404`.